**Evaluating platforms for an agent project. Is Managed Agents usable on Claude Models on Google Cloud (Anthropic managed), and what would I be giving up?**

Managed Agents works there, through the platform's own SDK client: `AnthropicGoogleCloud` in Python and TypeScript, `googlecloud.NewClient` in Go, `AnthropicGoogleCloudClient` in C#. These clients are in beta.

Two differences should go into your estimate. MCP tunnels aren't available, so a design that depends on them won't work on this platform. Self-hosted workers are also more effort, because you write them yourself. The pre-built workers don't apply here, the usual setup steps for environment keys don't either, and the `ant` CLI's `ant beta:worker` command isn't supported.